**Can I let Claude read public web pages without giving shell commands internet access?**

Yes. In Claude Desktop on 3P (third-party deployments), add this limited entry to `allowedEgressHosts`:

```json
{"host": "*", "tools": ["WebFetch"]}
```

Web fetch in tasks and chats can then open any public web page, and the entry opens nothing to commands. Private addresses are refused, although behind a proxy the proxy can decide.

If the list has no plain entry beside this limited one, the rest is treated as unset unless you add `none.invalid`. Older apps and terminal Claude Code see such a list as empty or unset. In Code, web fetch is not limited to this list at all.